**Q: Suppose I kill the dev server of the assistant-ui Managed Agents quickstart and start it again later. My old chats should still be there, tool calls and charts included, correct?**

Correct. None of the conversation data is stored in the app, so after you kill the server, restart it and reload, every conversation comes back. When you open an old chat, Anthropic's assistant-ui quickstart replays `sessions.events.list()` from the Claude Managed Agents session through its reducer, the function that turns events into chat messages. Tool calls, approvals, denials and the chart are all rebuilt from that event log, which the README gives as the reason nothing can be stale.